**Reaching Claude's working files from a hook in the desktop app**

A hook in a Claude Code session that the desktop app started in a git worktree usually runs in the main checkout's root, with `${CLAUDE_PROJECT_DIR}` pointing there. The files Claude is editing live in the worktree, the separate checkout made for that session. That folder is also where instructions in `CLAUDE.md` files and `.claude/rules/` are loaded from. To find it, the hook looks at its input, where the field that carries the worktree's path is `cwd`.